# Worked example: extracting the final JSON value from Claude Sonnet 5.5 in Python

Suppose structured outputs can't be used, so a Claude API prompt asks Claude Sonnet 5.5 to total some figures and reply in JSON. In this situation the model often shows its working in the response text before the JSON, which usually holds the correct answer. An illustrative reply:

```text
Draft: {"total": 40}
One line of 12 was missed, so the sum is 52.
{"total": 52, "lines": [40, 12]}
```

Parsing the entire string fails. Cutting from the opening `{` to the closing `}` also fails, because the range covers the draft, the prose and the final object; Claude Sonnet 5.5 occasionally produces such drafts. The following function takes content blocks as dictionaries and scans instead:

```python
import json

def last_json(blocks, stop_reason):
    if stop_reason == "max_tokens":
        return None  # failed response
    text = "".join(b["text"] for b in blocks if b["type"] == "text")
    decoder = json.JSONDecoder()
    found, i = None, 0
    while i < len(text):
        if text[i] in "{[":
            try:
                found, i = decoder.raw_decode(text, i)
                continue
            except json.JSONDecodeError:
                pass
        i += 1
    return found
```

Only `text` blocks are read. After each successful parse, the index jumps to the end of that value, so `[40, 12]` is never mistaken for the answer. The function returns the last object. The caller should confirm that the expected fields exist and retry a single time if they don't. In testing, this method made nearly all responses usable and left accuracy unchanged.

An answer consisting of several values in a row, such as one record per line, needs an extension: keep the whole last run of values separated only by spaces, commas or line breaks.